**Hey all, categorizing calls for a client-side throttle.** *I've got two buckets for Claude Managed Agents, create and read. Fetching one item is obviously a read. What about listing, and what about streaming? Streaming feels like its own thing.*

All three go in the read bucket. Claude Managed Agents (beta) classes retrieve, list and stream as read endpoints, and read endpoints are limited to 1,200 requests per minute for each organization. Streaming sits with the reads, so it belongs under that 1,200 figure and not under the create limit. Keep the create bucket for requests such as making agents, sessions and environments, which are limited to 300 requests per minute per organization. Your throttle covers only these endpoint limits, and the organization's spend limits and usage-tier rate limits apply as well.